**For `web_fetch` on a Managed Agents agent, I was going to list `https://docs.example.com/api` as allowed and send `"blocked_domains": []`. Is that fine?**

Neither part works. Entries in `allowed_domains` or `blocked_domains` have to be plain hostnames such as `docs.example.com`, without a scheme, a port or a path. An empty list is rejected, so drop a field you don't need. The two fields also cannot be combined on one override. Each list can hold up to 64 entries.

A corrected item for the `configs` array of the built-in toolset, `agent_toolset_20260401`, looks like this:

```json
{"name": "web_fetch", "allowed_domains": ["docs.example.com"]}
```

These rules belong to the Claude API's Create Agent endpoint (`POST /v1/agents`), a beta that requires `managed-agents-2026-04-01` in the `anthropic-beta` header.